**First check for a silent plugin hook in Claude Code**

A plugin hook in Claude Code can load cleanly and still never fire, and one cause is a name clash: two enabled plugins share a name, and the other copy registered its hooks. Rule this out before inspecting event names or matchers. Type `/plugin` at the Claude Code prompt and open the details of the plugin whose hook is silent. The clash is confirmed by a note there whose opening words are `Its hooks.json hooks do not run`.